**Month-end checklist: reviewing October usage by product and Claude Tag category**

Use this checklist for an existing integration with the legacy Claude Enterprise endpoint `GET /v1/organizations/analytics/user_usage_report` and a `read:analytics` key. New work belongs on `GET /v1/organizations/analytics/usage`.

- [ ] **Pick the date.** Late events and reconciliation can revise values until about 7 days after the calendar month ends, so October 1 figures can change until about November 7. Refreshes typically happen every 4 hours.
- [ ] **Compare the range with the watermark.** `data_refreshed_at` is the RFC 3339 timestamp of the export behind the response, and data beyond it is incomplete. Keep `ending_at` at or before it for stable results. If it is null, no export covers any part of the range yet, and `data` is empty.
- [ ] **Request the dimensions.** Add `group_by[]=product` and `group_by[]=claude_tag_category`, since neither field is populated otherwise.
- [ ] **Map the products.** Values include `chat`, `claude_code`, `cowork`, `office_agent`, `claude_in_chrome`, `claude_design`, `chat_cowork_unified`, `claude_meetings`, `science`, `cc_security_autopatch` (work that Claude Security runs for the organization) and `claude-tag` (Claude Tag, the Claude product in Slack). Leave room for null, when no known surface can be attributed, and for "other", under which some unattributed usage is reported.
- [ ] **Label the spend categories.** `dm` is direct messages with Claude, `engaged` means a person addressed Claude in a channel or thread, `proactive` means Claude responded unaddressed, `scheduled` means a scheduled routine ran, and `monitoring` is Claude watching a channel it was asked to monitor. Usage that is not Claude Tag has a null category, and new categories may be added.
- [ ] **State the coverage.** Only usage attributed to a user account is included. Claude Tag usage in Slack channels is left out, and one-to-one direct messages appear only for members who have connected a Claude account.